**Any harm in launching `ant beta:worker` straight on my dev laptop while I test self-hosted Claude Managed Agents?**

Yes, avoid that. A worker runs the agent's shell and file tools, and the agent's `bash` tool is a real shell with the same permissions and network access as the worker process. The worker does nothing to isolate that shell, so on your laptop the agent could reach whatever the worker process can reach.

Isolation comes from what the worker runs in. When you start a worker yourself, put it in a disposable container or VM that holds nothing you need to protect. Alternatively, use the Docker Compose stack or the `cma-sandboxes` Helm chart, which start each session's worker in a container or pod of its own.